Half of a test suite at a pharmaceutical distributor passes and half is skipped. The backup tool under test reads both Claude event logs and staff chats, but the team's throwaway Claude Console organization only ever yields events.

Covering every Compliance API endpoint takes a Claude Enterprise sandbox organization linked to a Claude Console organization under the same parent. That pairing lets the suite use both key types:

- An Admin API key, created in Claude Console, exercises the Activity Feed, the record of who did what and when.
- A Compliance Access Key, created in claude.ai, exercises the chat, file, project, and session endpoints.

A standalone Claude Console organization is enough for the feed only, since the endpoints that return message bodies and file contents serve Claude Enterprise content. Test organizations use the same enablement process as production organizations, so the team enables the Compliance API and creates keys as it would for the live system.